The Zoom plugin's OAuth flows guide, part of Anthropic's knowledge-work-plugins repository, lists a token storage choice for each of Zoom's four OAuth flows. Tokens from Server-to-Server (S2S) OAuth and the Chatbot flow go in Redis, as ephemeral storage. Tokens from User OAuth and Device Flow go in a database, as persistent storage. The two database flows are the ones that issue refresh tokens.